Consider a create request in Claude Managed Agents (beta) that carries five opening events, the fourth of which is invalid. The outcome is a rejected request and no session, not a session with three events. Had all five passed the content rules of the send events endpoint, each would have been persisted in list order with a server-assigned ID before the response returned, just like events posted right after creation. This is the all-or-nothing validation of `initial_events`.